**Questions and Answers: Is the Claude Tag Skills View Relevant to You?**

*What does the Skills view in Claude Tag analytics measure?*
It measures skill use in Slack. For each skill attached in your organization's Slack channels, the view shows how often Claude runs it. It also shows which of those attached skills go unused.

*Which account types is it listed for?*
Anthropic lists the Skills view for Team accounts and Enterprise accounts. The feature is labeled beta.

*Which surface does it cover?*
Slack is the listed surface. The skills it reports on are the ones attached in Slack channels.

*Which part of an organization is it meant for?*
The listing names IT and admins as the department it is aimed at.

*Where do I find it?*
Look in Analytics, where the Skills view appears. A second path starts from admin settings: follow the Usage links there to reach the same view.

*I work on a Team account and want to know whether Claude ever runs a skill we attached in Slack. Does this help?*
Yes, that case matches the listing and the purpose. Team is one of the two listed account types, Slack is the listed surface, and the view identifies unused skills as well as how often Claude runs the others. Open it from Analytics or from the Usage links in admin settings.